A release manager has a working Zoom integration and now must test it, slim it down, publish it, and watch it in production.

The `zoom-general` skill of the partner-built Zoom plugin for Claude (anthropics/knowledge-work-plugins) indexes guides for these later stages. Before release, "Testing and Development" covers local testing patterns, mocks, and safe development loops; "SDK Size Optimization" reduces bundle/runtime footprint; "SDK Wrappers and GUI" evaluates wrapper patterns and GUI frameworks around SDKs; and "HD Video Resolution" enables and troubleshoots high-definition video requirements. For shipping, "Marketplace Publishing" prepares a Zoom app for Marketplace review and ships it, while "Enterprise App Deployment" deploys, governs, and operates integrations at enterprise scale. Once live, "QSS Monitoring" tracks Zoom quality statistics and performance indicators, "Minutes Calculation" computes usage and minute metrics across meetings/sessions, and "Usage Reporting and Analytics" collects and analyzes usage/reporting data.